The enterprise proposal executive summary example in the Brand Voice plugin, which Tribe AI built for Claude Cowork, rates its enforced version on three tone settings. Formality is high, with structured, precise language. Energy is medium, described as measured confidence and not hype. Technical depth is high, since the fictional summary names specific features (buying signals, tech stack analysis) and includes ROI math, such as its illustrative statement "ROI breaks even at week 6."